**Q: I've moderated other projects. Is it correct that claude-tag-plugins ties permanent bans to a pattern of violations?**

That's correct. Permanent Ban, the fourth and last enforcement level in the Code of Conduct for anthropics/claude-tag-plugins, applies to demonstrating a pattern of violation of community standards. The Code says this includes sustained inappropriate behavior, harassment of an individual, or aggression toward or disparagement of classes of individuals. The consequence is a permanent ban from any sort of public interaction within the community. Violating the terms of a Warning (level 2) or a Temporary Ban (level 3) may also lead to a permanent ban.